`isVideoOff` and `isAudioOff` are fields of `JoinParam4WithoutLogin`, the Zoom Windows Meeting SDK struct for joining a meeting without logging in. The join example in the authentication guide of the Zoom plugin for Claude (`anthropics/knowledge-work-plugins`) sets the first to true and the second to false. Its comments give the reason: a bot typically joins with video off but keeps audio on to hear.

```cpp
param.isVideoOff = true;   // Bot typically joins with video off
param.isAudioOff = false;  // But audio on to hear
```